A script that trims permissions from a custom role timed out, so Mateo, a platform engineer, ran it again. His change log now shows the same permission removed twice, and he suspects someone added it back in between.

The duplicate has a simpler explanation in the Claude Compliance API. In the feed at `GET /v1/compliance/activities`, a request to remove permissions from an RBAC (role-based access control) custom role produces one `rbac_role_permission_removed` activity for every permission it asks to remove. That includes permissions the role already lacked, which lets a retry leave a complete audit record.

Mateo's second run therefore logged entries even for permissions the first run had already cleared. An `rbac_role_permission_removed` entry shows that removal was requested; it does not prove the role held that permission beforehand, so his log should not treat it as such proof.